**In the handshake-based MCP model, what happened to my client if the server instance crashed mid-session?**

The session state was lost with the instance. SEP-2575, created on 2025-06-18, used this scenario to argue that stateful Model Context Protocol (MCP) has poor resilience and fault tolerance. Recovery fell to the client in three steps. It had to detect the connection failure, establish a new connection (likely to a different server instance through the load balancer), and then run the entire initialization handshake again. The proposal called this process disruptive and inefficient, and noted that it adds complexity around "resumability". This weakness was one of its reasons for proposing to remove the handshake.